A parking-permit service wants to check whether its Claude-powered assistant answers drivers well, so a developer copies forty complaint tickets into a quick web page for a colleague to read. The page template drops each ticket body straight between two tags.

Those tickets are the inputs of an eval, a set of test cases that the app is run on and graded against. The Claude API skill's build-eval workflow (`/claude-api build-eval`) treats text from production transcripts, support tickets and logs as untrusted. Anyone could have typed it, and a ticket containing a `<script>` tag would run in the colleague's browser once it is interpolated into hand-written HTML.

The developer drops the page. The tickets go into a markdown file, or through the workflow's report builder, which escapes, sanitizes and sandboxes case text before showing it in `report.html`.